**Path climbs out of the plugin** and **Command reaches above the plugin folder** are two blocking findings in Claude plugin directory validation. The first is for a path in `plugin.json` that contains `..`. The second is for a path in a command or script that uses `..` to climb out of the plugin folder, the folder containing `.claude-plugin/plugin.json`. Both come from one rule: every file that a hook, an MCP server command, or a script uses stays inside the plugin folder, and every component path in `plugin.json` points inside it.